# Worked Example: Repairing a Zoom Admin Script

Suppose an admin script reads many Zoom users, creates meetings and deletes users, and it keeps running into rate limits. Each repair below applies advice from the rate-limits reference in the Zoom plugin, a partner-built Claude plugin in Anthropic's knowledge-work-plugins repository.

**Reading users.** The script calls `getUser` for each ID, which costs N API calls for N users. A paginated list endpoint replaces that loop:

```javascript
const users = await listUsers({ page_size: 300 });  // 1 API call
```

**Repeated lookups.** The same URLs are fetched again and again. Caching GET responses in a `Map`, with data and timestamp kept per URL, answers repeats for 60000 ms (1 minute):

```javascript
const cache = new Map();
const CACHE_TTL = 60000;  // 1 minute

async function cachedGet(url, options) {
  const cached = cache.get(url);
  if (cached && Date.now() - cached.timestamp < CACHE_TTL) {
    return cached.data;
  }

  const response = await fetch(url, options);
  const data = await response.json();

  cache.set(url, { data, timestamp: Date.now() });
  return data;
}
```

**Remaining volume.** Calls that are still needed go through `RateLimitedQueue`, the reference's JavaScript class for high-volume applications. Its defaults are `maxConcurrent = 10` and `minDelayMs = 100`: at most `maxConcurrent` requests run at once, and a pause of `minDelayMs` follows each finished request before the next is taken.

```javascript
const queue = new RateLimitedQueue(10, 100);
queue.add(() => fetch('/api/users/1'));
```

**Creating meetings.** Creation fails at 100/day. The limit is per user, so the remedy is a different host.

**Deleting users.** Concurrent DELETE errors appear when requests for one user overlap. The script must serialize DELETE operations on the same user.